**Question:** We saved a copy of the Enterprise Frontier Safeguards eligibility list when we launched. Can we keep using it, and if a newer one exists, must we re-screen everybody?

**Answer:** Don't keep relying on the saved copy, and don't re-screen your existing customers. Check for a new version of the eligibility list, and apply the newest version to customers your platform hasn't marked as eligible yet.

Customers you already serve are treated differently. A customer who was eligible at the time you first served them with Enterprise Frontier Safeguards (EFS) remains eligible, even if a later version of the list no longer includes them. The exception is when Anthropic tells you otherwise.